The Claude Tag guide for startups, published by Anthropic on November 13, 2026, reported that NavigateAI's mean time to resolve issues had improved with Claude. In one case, Claude had the root cause eight minutes after a Sentry alert fired, and the fix was merged 93 minutes after the alert. Mike Chen, NavigateAI's head of engineering, said fast-moving startups typically have to pick speed over structure, and that Claude Tag gives NavigateAI both.